The **X** beside the selected line count, in the prompt box of the Claude Code VS Code extension, excludes the selected lines from your message. Claude sees the text you select in the editor by default, and this control drops a single selection. When you select different text, the line count returns.